**Q: We A/B test several Claude Opus versions with one 3,000-token prompt. I figured Opus is Opus as far as caching goes, but results differ. Why?**

A: Opus versions don't share one minimum cacheable prompt length:

| Minimum | Models |
| --- | --- |
| 512 tokens | Claude Opus 5.6, 5.5, 5 |
| 1,024 tokens | Claude Opus 4.8, 4.1 |
| 2,048 tokens | Claude Opus 4.7 |
| 4,096 tokens | Claude Opus 4.6, 4.5 |

Your prompt clears the bar everywhere except Claude Opus 4.6 and 4.5, which process it uncached with no error. These minimums hold on the Claude API, Claude Platform on AWS, Google Cloud (Google managed) and Microsoft Foundry. On Anthropic-operated platforms, Claude Opus 4.5 is deprecated and Claude Opus 4.1 is retired.